To allow or deny a feature of the Claude Office add-in, an admin writes three things: whether the rule permits or blocks ("allow" or "deny"), which feature or features it covers (one slug or an array of slugs), and optionally which documents it applies to. That last part has a `type` of "open_file" or "uploaded_file", a list of `identifiers` and an optional `description`. Together these form a statement in `access_policies`, as the claude-for-msft-365-install plugin in anthropics/financial-services documents it. Unrecognized slugs are skipped and reported, so the format stays forward-compatible.

```json
{ "effect": "deny", "action": ["file.upload", "skills.authoring"] }
```